**How do I remove the shorter time limit from a Claude Desktop SSH host?**

*We tried a one-hour cutoff on our Linux server and it kept ending long turns. Do I blank out the file or set the number to zero?*

Do neither, since an empty file and a value of `0` are both errors that stop remote servers from starting new Claude Code engines. Delete the file instead. As root on the Linux host, run:

```bash
rm -f /etc/claude-desktop-ssh/settings.json
```

That turns off the shorter no-connection limit, which is the administrator-set time after which Claude Desktop's remote server and its engines stop when no Claude Desktop is connected. The standard stop after 30 days with no connection still applies.